A consultant named Dario keeps separate git settings for each client, loaded conditionally from his main git configuration. While working in a personal project, he starts a Claude Code cloud session that uploads the local repository. It is refused with `Not uploading this working tree`, and the message points to a client's config file that shouldn't apply here.

That can happen. The refusal appears when the upload can't follow `core.ignoreCase`, `core.attributesFile` or `attr.tree`, the settings that decide which attribute rules apply to files. The file it names may be one that the git configuration pulls in through an `include` or `includeIf` directive, even when the directive's condition doesn't match the current repository. The same holds for an ultrareview of a branch. Nothing was uploaded, and Dario should apply the fix given in the message's final sentence.